**Q: I'm new to Google Cloud. What has to be in place before my first call to Claude Models on Google Cloud (Anthropic managed) can go through?**

Claude Models on Google Cloud (Anthropic managed) is the Claude API, run by Anthropic and reached through your Google Cloud project. Work through this list first:

1. A Google Cloud project that has an active subscription and an Anthropic organization whose setup is complete.
2. The gcloud CLI, installed if you're developing locally.
3. The IAM role `roles/claude.user`, granted on the project to whichever identity makes the calls.
4. Application Default Credentials for that same identity.
5. Your project ID, plus your workspace ID, which starts with `wrkspc_`.

Items 3 and 4 must refer to the same identity: the credentials you use need to belong to the account that holds the role.